**Turning off SSH sessions in Claude Desktop**

To stop Claude Desktop users from running SSH sessions at all, an administrator gives Desktop a host list that nothing can match. Deleting the list doesn't achieve this, since a missing key places no limit on hosts. What works is a list with zero entries, and it has to appear in each managed source rather than just one. The setting is `sshHostAllowlist` with an empty array as its value:

```json
{ "sshHostAllowlist": [] }
```